Checking on a build over and over, or closing the turn with nothing to say, would be the only choices for an idle Claude model while a long job runs. Async tools on the Messages API, supported by `claude-opus-5-6` and other models from Claude Opus 4.8 on, add a third choice. When the build has been answered with a running result (a `tool_result` whose `status` is `"running"`) and no other work or message remains, Claude can pause until the output arrives. The tool that provides this pause is the wait tool, declared in `tools` with type `wait_20261101` and name `wait`.